**Q: Before I plan my driver, can someone list every action `browser_toolset_20260801` offers?**

The beta browser toolset `browser_toolset_20260801` has these member tools, grouped here for reading:

- Navigation and tabs: `navigate`, `list_tabs`, `new_tab`, `switch_tab`, `close_tab`
- Reading: `read_page`, `get_page_text`, `read_console`, `read_network`, `find`
- Forms and files: `form_input`, `file_upload`
- View: `scroll_to`, `scroll`, `screenshot`, `zoom`
- Mouse: `left_click`, `right_click`, `middle_click`, `double_click`, `triple_click`, `hover`, `left_click_drag`, `left_mouse_down`, `left_mouse_up`, `mouse_move`
- Keyboard: `type`, `key`, `hold_key`
- Other: `wait`, `javascript_exec`

In an Anthropic TypeScript SDK driver, you override only the members your backend supports, and the others are sent to the API as `enabled: false`. The method for `type` is named `type_`.